**My SIEM has an activity newer than the `attested_at` the endpoint returns. Is the endpoint stale?**

Check for a neighbor first. In the Compliance API's Security posture daily check, take an `attested`, `changed`, `renewed`, or `cleared` activity that is newer than a present attestation's `attested_at`. If another activity has almost the same time, the verdict is Expected, because changes made at almost the same time can be stored in either order.

With no such second activity, the verdict is Look into: contact Anthropic support, once. The same goes for an `attested`, `changed`, or `renewed` activity whose `created_at` equals `attested_at`, with `state` `in_force` (or `null`) and a `status` that does not pair with the activity's value. Act on either only after the next run that reads the organization shows it again.